Marcus inherited a household from a retiring colleague and isn't sure whether it owns any private funds. He needs his prep notes to show whether anyone actually looked. In the `/pre-meeting` skill of Anthropic's Claude for Financial Advisors plugin, the held-away alts check reads a connected alternative investments platform and reports an empty result openly. If the read returns `NOTHING FOUND`, the line says nothing was found in the platform for the household and states what was searched. If it returns a count of none, the line says the same and states what was asked for. Either way, the advisor knows the platform was checked and nothing was guessed. A connected platform whose read comes back `PARTIAL` gets different wording: "— alts coverage not checked; run /alts-brief if this household holds alternative investments".